An administrator can overrule a Claude plugin's security scan by allowing a specific version whatever the scan concluded, and such an allowance can later be withdrawn. Granting and withdrawing share a single activity type in the compliance feed at `GET /v1/compliance/activities`. An `action` of `allowed` means the allowance was recorded, `revoked` means it was taken away, and `unspecified` is the remaining possible value. The type that carries this `action` field is `claude_plugin_security_scan_override_updated`.